**Before and after: a pytest helper for a Claude invoice-extraction eval (Python)**

A team already tests its Claude-powered app with pytest, so its eval (inputs, a runner and a grader) lives in the same suite. Nothing more is required: an eval adapts to the codebase, with no framework to adopt, no repository restructuring and no mandated input schema. In this example, `extract_invoice` is the team's own production function, and it returns a dict that includes metrics. Both versions call it, because a Claude call rebuilt inside the eval would silently diverge from production and measure the wrong thing.

Before:

```python
def run_case(case, rows):
    result = extract_invoice(case)
    rows.append({
        "cost_usd": result.get("cost_usd", 0.0),
        "latency_s": result.get("latency_s", 0.0),
        "usage": result.get("usage", {}),
    })
```

The defaults are the flaw. If a field name is mismatched, the helper records `$0.00`, `0.0` or an empty `usage` as though it had been measured. Such values are almost never real. Besides a name mismatch, they can come from a silent lookup failure or from a default that concealed an exception, and all of these count as runner bugs.

After:

```python
REQUIRED = ("cost_usd", "latency_s", "usage")

def run_case(case, rows):
    result = extract_invoice(case)
    missing = [name for name in REQUIRED if name not in result]
    if missing:
        raise RuntimeError(f"successful case lacks {missing}")
    rows.append({name: result[name] for name in REQUIRED})
```

Now a case that succeeds without a required field raises an exception, and no row is written. The fault is loud instead of passing for a result.